A monthly Claude Enterprise cost total that you retrieved last week can differ when you retrieve it again, because values may be revised and a month has no set date on which they become final. New usage usually shows up inside 4 hours, with a possible delay of as much as 24 hours. These timing rules describe the cost and usage endpoints in the Claude Enterprise Analytics API.